**Q: I've run setup for the Sentry triage quickstart. What's left, and if I tweak the prompt later, saving the file is enough, isn't it?**

Two commands remain:

```bash
uv run python deploy.py
uv run python run_now.py
```

`deploy.py` reads the three IDs (agent, environment, vault) from `claude-lock.json`, creates the Managed Agents deployment, and appends `CLAUDE_DEPLOYMENT_ID` to `.env`. `run_now.py` streams a manual run and downloads `TRIAGE_REPORT.md` to `reports/<session_id>/`.

Saving the file is not enough, because the deployment keeps the agent version it pinned. To change the prompt or model, edit `agents/sentry-triage.md` and re-run `./agents/setup.sh`, which publishes the change and re-pins the deployment.